# Questions and answers: monitoring dropped thinking on the Claude API

Preserved thinking means that the Claude API checks each replayed `thinking` block against the conversation before it. This prefix check fails after an edit, and with `prefix_mismatch_behavior: "drop_block"` the block is dropped. The response field `input_transformations` requires the beta `thinking-binding-controls-2026-08-01`.

**Can my pipeline read just the diagnosis header?**
No. That header is unpublished and sent on a best-effort basis, whereas `input_transformations` is the contract. Whenever the header fails to arrive, a header-only pipeline overlooks a drop that really happened.

**My requests go through a proxy and I never see `input_transformations`. What should the proxy do?**
It should return the field to you, and forward your `anthropic-beta` values and `thinking.block_binding` without altering them. A rewrite inside a library, proxy or gateway is an edit that you have no way to see or repair. If its options schema refuses unknown keys, you also cannot select `"drop_block"` through it.

**Entries per request keep climbing in long conversations. Is the harness getting worse?**
That number cannot tell you. One stale block fails on every request after the edit, so the count follows conversation length upward. Track the conversations that have a first break, and note the turn where it occurred.

**The API reports a mismatch, but my stored conversations show no difference. Why?**
Check where the capture came from. One that was reassembled from ORM or domain objects conceals the re-serialization that the check detects. Take the capture at the HTTP layer and compare those requests.